Going from an issue number to a posted reply takes eight steps in the Claude Cookbooks issue workflow. Claude begins by gathering the issue's context, classifies it, and checks for related context. Next it drafts a response and suggests labels. The last three steps involve the user: Claude presents the review, gets approval, and takes action if that approval is given. This sequence is the body of the review-issue command, `.claude/commands/review-issue.md`, in anthropics/claude-cookbooks on GitHub.